Missing page content in a Claude API response can be a matter of ordering. Say Claude asks for a product page and calls the application's own inventory lookup tool in one group of parallel tool calls. The API returns control before retrieving the page, and it retrieves the page after the application replies with the lookup's `tool_result` block. The application does not fetch the page itself. The response that leaves this web fetch call pending carries `stop_reason: "tool_use"`.